**Q: How should I write up a bid/no-bid decision?**

Keep it short and name the reason, says the go/no-go reference in the grant-rfp-writer skill of Anthropic's Small Business plugin. Its sample no-bid cites the disqualifying requirement and notes when the bid could become a target:

```
NO-BID — Solicitation W912-26-R-0043, HVAC maintenance, Fort Whitfield

Reason: mandatory past performance requires 3 federal contracts over USD 500k
in 5 years. Okonkwo Mechanical has 1 (USD 310k, 2024). Hard disqualifier in
Section L.

Worth noting: this recompetes in 2029. Two more qualifying contracts by
then makes it a real target.
```

Its sample go has lines for eligibility, mandatories, mechanics, capacity and odds, then ends with a recommendation and a flag: "Recommend go. Flag: get the DOE portal password confirmed this week."